**Questions and answers on using Triple Whale with Claude**

*What is the Triple Whale plugin?*
It is an entry in the Claude marketplace on claude.com that connects Claude to Triple Whale. Its purpose is to let users analyze real-time data and ask plain-language questions about their business across every channel.

*Which tasks does it cover?*
By the listing's account, users can pull KPIs, meaning key performance indicators, and compare channels. They can also break down performance and find out what changed and what is driving results.

*Does a user need to know SQL?*
The listing says that these tasks are done "all without writing SQL or switching dashboards." SQL is a language for querying databases. Two of the plugin's tools, `find-sql-examples` and `run-sql`, have SQL in their names, but the listing's claim is that the user asks in plain language and does not write queries.

*Is it necessary to move between dashboards?*
No, according to the same sentence of the listing, which says the work is done without dashboard switching as well as without SQL writing.

*How many tools does the plugin list, and what are they called?*
There are ten: `explain-metric-change`, `find-sql-examples`, `get-available-tables`, `get-date-range`, `get-shop-info`, `get-summary-kpis`, `get-table-schemas`, `pixel-attribution`, `run-sql` and `search-knowledge-base`.